Previewing `agent.message` and previewing `agent.thinking` give different results in Claude Managed Agents event deltas (beta). A previewed `agent.message` produces an `event_start` followed by `event_delta` events that hold text fragments. A previewed `agent.thinking` produces the `event_start` alone, which marks the beginning of a thinking block, and no deltas follow it. The buffered `agent.thinking` event that concludes the preview is only a progress signal and contains no thinking content.